Dena owns a small landscaping company and asks for a rundown before meeting her crew. Her email connection fails partway through, but she still wants the rest of the picture. The business-pulse skill in Anthropic's small-business plugin gives Claude a specific response to a Gmail auth error. Claude continues the pulse, the skill's business briefing, without the Watch List section, notes the problem in the appendix, and leaves every other section untouched:

```
Claude: [Gmail auth error]
        → continues pulse without Watch List section
        → appendix: "Gmail — auth error; Watch List unavailable this run"
        → all other sections unaffected
```

The pulse still delivers value this way, and Dena learns why the Watch List is missing. The skill's stated aim is that the owner is "informed, not alarmed."